A first-year graduate student tries to link the lab's shared Linux server to Claude. Setup calls for administrator rights, and her account on the server doesn't have them.

Connecting your own compute, such as a server, lab machine, or cluster, to Claude Science (beta, paid Claude plans) can require `sudo`. She doesn't need those rights herself:

1. She asks the machine's admin to run the line shown in the terminal.
2. After the admin has done so, she runs the **Add compute** command again.

If the admin wants to know what the line does, it installs bubblewrap, the tool that sandboxes Claude's code on the machine.